The `webhook-*` headers carry the signature on an Inference hooks request, the `POST` that Anthropic sends to an AI security server for an allow or deny verdict. They are present only once the organization, which must be on Claude Enterprise, has a signing secret. One of them, `webhook-id`, equals the `request_id` field in the JSON body. That value is an opaque identifier for one frame, meaning one request, and is meant for correlation.